**Claude API, model with preserved thinking. Will switching `tool_choice` or effort invalidate my thinking blocks?**

Neither change does. Thinking blocks remain valid when you change `tool_choice` or the effort level, even in cases where that change invalidates the prompt cache. In Java and PHP the option is named `toolChoice`, and in C# and Go it is `ToolChoice`.

Cache invalidation and thinking-block invalidation are separate effects. A new `tool_choice` invalidates the messages cache, and a new effort level can do so too, but the blocks stay usable. By contrast, on models with preserved thinking, editing the tools, system prompt or an earlier message invalidates later thinking blocks, and sending those back can produce a 400 error.